When no tools are connected, Claude is told to build the feature spec entirely from what the user supplies, without asking them to connect anything. Where connections exist, three placeholder categories add context. Mockups, wireframes, design explorations and design system components come from ~~design. Prior specs, design docs, research documents, user research findings, meeting notes and decision records come from ~~knowledge base. Related tickets, epics or features, dependencies, and existing requirements or acceptance criteria come from ~~project tracker. These rules form step 3 of write-spec, a skill in Anthropic's product-management plugin.